**I'm weighing whether to add WP Repo Standard to Claude. What repo features does its listing actually promise?**

The Claude marketplace listing for WP Repo Standard names five things: automatic versioned releases, a deploy switch, linked issues, a protected main branch and WordPress skills for Claude. The deploy switch shows up again in the description of the adopt command, which adds a deploy workflow with an on/off switch to an existing WordPress plugin or theme repo. The protected main branch appears in the new command, which applies the protected-main settings when it creates a GitHub repo for a plugin started from wordpress-plugin-boilerplate. These features are as the listing describes them.